A QA engineer, Fatima, has a check proving that Claude answers the first message on a new machine image. She also wants evidence that a second message in the same conversation gets through and is answered.

In a test loop for a Claude Code self-hosted environment (public beta on Team and Enterprise plans), she sends the follow-up with the `session_id` printed when the session was created:

```bash
claude -p "<message>" --cloud <session_id> --output-format json
```

The command posts a user event to the existing cloud session and exits. Her script first waits for the initial reply in `$E2E_REPLY_DIR/<session_id>.txt`, then sends the follow-up, then waits for the second reply the same way. A Stop hook on the test runner appends each turn's final reply to that file once the turn completes, so both answers land in one place.